**One credential for three project areas**

Three keys sit in the config file of a weather-alert service, one each for its staging, production, and analytics workspaces on Claude Platform. The maintainer, a Workspace Admin in all three, would prefer a single key and assumes his admin status lets him make it.

What he wants is a Developer API key scoped to the organization, which picks its workspace through a workspace ID header sent on each Claude API request. Being a Workspace Admin doesn't settle whether he can create one. His organization role, held at the organization level and separate from his workspace roles, decides it. That same organization role governs two other cases: creating service account keys and creating keys for the default workspace. His workspace role covers personal keys and legacy workspace keys within his workspaces, so the organization role is the thing to check.